The Compliance API Activity Feed covers one part of customer-managed encryption keys (CMEK) and leaves out another. Changes to your CMEK configuration show up in it. Key operations, meaning the operations Anthropic performs with your key such as wrapping and unwrapping data keys, are absent. Your cloud's audit log is the place that can record those.